The finance manager at a translation agency has to put a monthly figure on a pilot project. Her engineers expect to send about 4 million tokens to the model and get about 1 million tokens back, tokens being the units in which model input and output are counted and billed.

For Claude Fable 5, Anthropic announced a price of $10 per million input tokens and $50 per million output tokens. At those rates the pilot comes to $40 for input and $50 for output, or $90 a month. An output token costs five times as much as an input token, so the smaller volume of replies makes up the larger share of her estimate.

Claude Mythos 5, the version for Project Glasswing participants, carries the same two prices: $10 per million tokens in and $50 per million tokens out.